Accepted but never echoed is a real outcome in Claude Managed Agents. Suppose a session has paused at its budget and a user presses the app's stop button. The event behind that button is accepted, has no effect, and does not show up on the session stream at all, so a "stopping" indicator that waits for the echo would keep waiting. The event is `user.interrupt`. Outside that budget pause it follows the usual path for a client-sent event: seen with `processed_at` as `null` while queued, then seen again with a timestamp.